**The event lifecycle of an outcome in Claude Managed Agents**

In Claude Managed Agents (beta, header `managed-agents-2026-04-01`), an outcome describes a session's desired end result, and a grader checks the agent's work against a rubric. The whole process is visible on the session event stream, which carries two relevant families of events. The `agent.*` events, such as messages and tool use, reveal the work being done toward the outcome. The `span.outcome_evaluation_*` events report on the grader's feedback process and on how many iteration loops have run. A session that has no outcome never emits them.

Three span events make up an evaluation.

`span.outcome_evaluation_start` fires when the grader begins judging one iteration loop:

```json
{
  "type": "span.outcome_evaluation_start",
  "id": "sevt_01def...",
  "outcome_id": "outc_01a...",
  "iteration": 0,
  "processed_at": "2026-03-25T14:01:45Z"
}
```

The `iteration` field counts revisions from zero. The first evaluation is `0`, and the re-evaluation that follows the first revision is `1`.

`span.outcome_evaluation_ongoing` is a heartbeat sent while the grader is busy. It tells you that grading is in progress and nothing more, because the grader's internal reasoning is opaque.

`span.outcome_evaluation_end` closes the cycle. It arrives when the grader has finished one iteration, or when the session is interrupted while an outcome is active. Its fields include `outcome_evaluation_start_id`, `outcome_id`, `result`, `explanation`, `iteration`, `processed_at` and `usage`, and `usage` breaks down into `input_tokens`, `output_tokens`, `cache_creation_input_tokens` and `cache_read_input_tokens`. The grader's summary of passed and failed criteria is found in this end event's `explanation`, so an application that displays feedback reads it there and not from the heartbeat.